**`sessions.update` and the budget cap**

`sessions.update` can raise, lower or remove the `budget` cap of a Claude Managed Agents session, provided the session was created with a budget. It accepts the same budget shape as `sessions.create`. This Python call (`anthropic>=0.121.0`) sets the cap of an existing `session` to $25.00:

```python
client.beta.sessions.update(
    session.id,
    budget={"type": "limit", "max_list_cost": {"currency": "USD", "amount": "2500"}},
    betas=["managed-agents-2026-04-01"],
)
```

Lowering the cap to or below what the session has already spent is rejected with a 400.